A founder of a small landscaping firm keeps a notebook of half-formed business ideas. Most stay unexplored, because every working day goes to clients and crews. She wonders whether a busy executive anywhere has found a way to follow up on such ideas.

Ben Vincent, CTO of the media agency Brainlabs, described one in Anthropic's Brainlabs case study. He treats Claude Cowork, the tool Brainlabs staff use to hand off tasks to Claude and collect finished work, as his personal ideation tool. His problem matched hers: "I have a bunch of random ideas that I never have the time to explore."

His method is to record the idea and let Claude do the research. In his words: "Now I can write the idea down in Cowork, and Claude will go investigate, build me a document, and I have all the information I need."